For a newsroom research tool, a developer has been cramming author, publication date and desk name into each article's heading, producing long strings like "Budget vote | metro desk | by R. Ortiz | updated Tuesday". The model needs to see those details, but they clutter the heading.

In the Claude API, a `document` block used with citations (pointers from Claude's answer to supporting passages) has a better place for them. Its `title` has a length limit, whereas `context` suits document metadata, written as ordinary text or as stringified JSON. Both fields are optional and are passed to the model without being cited. In Python:

```python
import json

document = {
    "type": "document",
    "source": {
        "type": "text",
        "media_type": "text/plain",
        "data": article_text,
    },
    "title": "Budget vote",
    "context": json.dumps({"desk": "metro", "author": "R. Ortiz"}),
    "citations": {"enabled": True},
}
```

Here `article_text` is the article body, the only part Claude can cite.